Marisol maintains an MCP server for a logistics team and wants the apps that download her workflow instruction files to be able to tell whether they got the right bytes. Her first attempt publishes uppercase checksums computed after she trims whitespace from each file.

SEP-2640, the Model Context Protocol Skills Extension proposal (created 2026-04-23, status Final), already fixes a format. A skill is a directory containing at least a `SKILL.md`, and its entry has a `resources` array of `{uri, digest, size}` triples. Each `digest` is the SHA-256 hash of the raw bytes of the file at that entry's `uri`, written like this:

```
sha256:{hex}
```

Here `{hex}` stands for 64 lowercase hexadecimal characters. Marisol should hash each file's raw bytes without trimming, emit lowercase, add the `sha256:` prefix, and publish one digest per file, `SKILL.md` included.